An attorney reviewing a draft AI usage policy needs to see which model policies, guidance and regulations it borrowed from, where each is published, when it was accessed and what was taken. In Anthropic's claude-for-legal repository on GitHub, the ai-governance-legal plugin's policy-starter skill has Claude record this in a table directly under the draft's header, with columns headed Source, URL, Accessed and What the draft took from it. The skill calls this table the Sources block.